**Tracing one `messages.parse()` call through the Anthropic Python SDK**

Follow a Pydantic class from definition to result and the role of the Python SDK in JSON outputs becomes clear. JSON outputs is the Claude API feature that makes a response follow a schema, and the structure can be described as a JSON schema or as a type in the developer's language. Here it is a type:

```python
from pydantic import BaseModel
# ...

class ContactInfo(BaseModel):
    name: str
    email: str
    plan_interest: str
    demo_requested: bool

client = Anthropic()

response = client.messages.parse(
    model="claude-opus-5-6",
    max_tokens=1024,
    messages=[{
        "role": "user",
        "content": (
            "Extract the key information from this email: "
            "John Smith (john@example.com) is interested in our Enterprise plan "
            "and wants to schedule a demo for next Tuesday at 2pm."
        ),
    }],
    output_format=ContactInfo,
)
print(response.parsed_output)
```

`client.messages.parse()` is the recommended method in Python. It works in four stages.

1. **Transform.** The SDK takes the schema of the model passed as `output_format` and transforms it.
2. **Send.** That schema goes to the API as `output_config.format`, a field that this code never writes by hand.
3. **Validate.** When the answer from `claude-opus-5-6` arrives, the SDK validates it.
4. **Return.** The parsed model is placed in `parsed_output`.

The `print` call shows the result:

```text
name='John Smith' email='john@example.com' plan_interest='Enterprise' demo_requested=True
```

Note the two similar names. `output_format` is the Python argument that accepts the Pydantic class, and `output_config.format` is the request field that the SDK fills from it.

One exception applies however the structure was described: in rare cases a response might not match the schema. On models later than Claude 5.5, a stop reason can indicate when that has happened.